**I read that ChatAndBuild's users already earned $84M from selling AI agents. Is that accurate?**

Not quite: the $84M is a projection, not money already earned. In Anthropic's case study, ChatAndBuild, a no-code AI app platform that uses Claude, estimated that its 140,000 users could sell the AI agents they create, and that these user-created agents could generate $84M in revenue in Year 1. The company estimated the figure could grow to $500M+ by Year 3. Both amounts are ChatAndBuild's own estimates and depend on users actually selling the agents they build.